**Q: Two machines, same failing `ant` command, different results: `2>/dev/null` hides the error message on one and not on the other. Why?**

Compare the installed versions of `ant`, the Anthropic CLI for the Claude API. When a request fails, the method, URL and status go to stderr. The error message is the part that moved: from `ant` 2.17.0 it also goes to stderr, while before that version it went to stdout.

```sh
ant beta:agents retrieve --agent-id bogus --transform-error error.message -r 2>/dev/null
```

On 2.17.0 or later, the redirect in this beta Managed Agents command discards the message along with the method, URL and status. On an older build, the message still appears because it is written to stdout. A script that must work on both can merge the streams with `2>&1`.